Outside agronomists sometimes join a dairy cooperative's Slack channels as guests. The co-op's PHP developer has two requests on her list: control what Claude does while those visitors are present, and control how Claude joins the conversation. Her config class types both as plain strings.

Both are objects in the Claude Tag API (beta, Claude Enterprise organizations only):

| Setting | Java, PHP | C#, Go | Accepts |
| --- | --- | --- | --- |
| `guest_policy` | `guestPolicy` | `GuestPolicy` | A guest policy object |
| `reply_mode` | `replyMode` | `ReplyMode` | A reply mode object |

The guest policy controls what Claude does while a Slack guest is in the channel. When no level sets it, the value is `{"type": "restrict"}`, an object and not the bare word. The reply mode controls how Claude takes part in the channel. Her PHP class should hold `guestPolicy` and `replyMode` as structured values.